**Q: What does IBM Guardium offer for Claude, and which frameworks does its reporting line up with?**

IBM Guardium is one of the available Claude Compliance API integrations. It helps organizations monitor data access and usage by agentic AI systems and helps ensure that autonomous activities remain within approved security boundaries. It comes with ready-to-use templates, customizable policies, continuous audit workflows, and compliance reporting aligned to frameworks such as EU AI Act, AIDA, PCI, SOX, HIPAA, GDPR, and CPRA, so security and compliance teams can demonstrate oversight of AI-driven activity.

The Compliance API is the interface that security platforms build on to monitor Claude, and it is available to Claude Enterprise plans and Claude Platform customers. For Claude Platform it provides activity feed events but no prompts or model responses.